**How multiple CLAUDE.md files combine**

CLAUDE.md files, the markdown instruction files that Claude Code gives Claude as persistent context, do not override one another. Claude Code concatenates every file it discovers into context. Across the directory tree, the order runs from the highest directory down to the working directory. As a result, a CLAUDE.md near the place where you launched Claude Code is read after the ones higher up, and the higher files remain in context alongside it.